# Acceptance test plan for a new self-hosted Managed Agents environment

These checks confirm that a team understands how its self-hosted environment behaves in Claude Managed Agents (beta). In such an environment, tools run in the team's own container. The environment under test is created with the Python SDK:

```python
client = anthropic.Anthropic()

environment = client.beta.environments.create(
    name="self-hosted", config={"type": "self_hosted"}
)
```

**Test 1: attach a `github_repository` resource to a session.**
Expected: a 400 error reading "Environment env_... is a self-hosted environment. `resources` are not supported with self-hosted environments." A `file` resource produces the same error.

**Test 2: deliver the repository the supported way.**
Put a pointer to it in `sessions.create(metadata={...})`. Expected: the team's orchestrator reads the pointer and clones the repository before dispatch.

**Test 3: attach a `memory_store` resource.**
Expected: accepted, since it is the only resource type that self-hosted environments take. On Claude Platform on AWS, expect the opposite result: session create rejects a memory store on a self-hosted environment, while a `cloud` environment attaches it as usual. Self-hosted sessions on Claude Models on Google Cloud (Anthropic managed) do not support memory stores either.

**Test 4: repeat with a deployment.**
Deployments that target a self-hosted environment follow the session rule and accept `memory_store` only. Attach the store through the API or an SDK, because the Console deployment form does not offer it for these environments.

**Test 5: block a domain at the firewall, then reach it two ways.**
Expected: a request from inside the sandbox is stopped, because VPC and firewall rules decide sandbox egress. A `web_fetch` call is not stopped by the firewall. Both `web_fetch` and `web_search` execute on Anthropic's servers in either environment type, so restrict them per tool with `allowed_domains` or `blocked_domains`, or turn them off.